`model_switch=A->B` is the line that `prefix_diff.py`, the preserved-thinking diff script for Claude API requests, prints on a pair of requests whose `model` field changed. The script never labels that change a MISMATCH. The companion probe handles blocks that the current model cannot read with its own counters: `model_drops=N` for each turn and `model_drop_turns` for each conversation. Both counters sit outside the prefix-break count.